Automatic document pulls are what a law school clinic gains by connecting Box storage; without it, documents are pasted in by hand and the plugin still works. The route depends on the product. Claude Code users add the Box MCP to their config or use `/mcp`. Claude Cowork users go through Settings → Connectors → Add → Box → sign in. Both sets of steps appear as sample wording for an unconnected connector in the `cold-start-interview` skill, part of the `legal-clinic` plugin in Anthropic's anthropics/claude-for-legal repository.